**Our Bedrock users on Claude Desktop get asked to sign in again every hour. I was told that's just how SSO tokens work. Is it?**

That hourly prompt was a bug. Claude Desktop v1.11187.4 (2026-06-05) fixed three Bedrock sign-in and session issues in third-party (3P) deployments:

- Expired SSO (single sign-on) tokens prompted a new sign-in every hour instead of refreshing automatically.
- SSO sign-in failed behind corporate proxies that intercept secure traffic.
- Resumed sessions failed on their first message.

The first item matches what your users describe. Check which version they run, and update anyone on a build older than v1.11187.4 to pick up all three fixes.